Status 204 No Content is what Zoom returns when a meeting update succeeds, as the Zoom plugin's rest-api skill describes it. Code that performs the update therefore checks the status and skips reading JSON from a successful reply, which is why the `updateMeeting` example returns `response.status === 204`. The request behind it uses the PATCH method on `https://api.zoom.us/v2/meetings/{meetingId}`:

```javascript
const response = await fetch(`https://api.zoom.us/v2/meetings/${meetingId}`, {
  method: 'PATCH',
  headers: {
    'Authorization': `Bearer ${accessToken}`,
    'Content-Type': 'application/json'
  },
  body: JSON.stringify(updates)
});
```